**The layout of a risk detection finding**

A finding is the record that risk detection in Claude Managed Agents shows an administrator when it flags an agent. Two routes lead to it. One is the email, which contains **Review flagged agent**. The other is the **Risk detection** page, where the administrator selects the risk. Both arrive at the agent's findings, which are grouped by session.

Expanding a finding reveals three labeled parts, and each answers a different question.

**What Claude found** answers "What did the agent do?" It describes the act that led to the flag.

**From the transcript** answers "What is the evidence?" It shows excerpts from the session. An administrator who wants more than an excerpt can open one and click **Open session** to read the whole session.

**What to do** answers "How should this be fixed?" It holds the recommended fix.

The recommendation can be carried out by hand or with Claude Code. For the manual route, click **Open agent** and change the agent yourself. For the other route, look under **Fix with Claude Code**, where a prompt is provided. **Show full prompt** displays its text so that you can read it, and **Open in** sends it to Claude Code.

The similar labels are easy to confuse. **Open session** is for reading what happened, **Open agent** is for editing the agent, and **Open in** passes the prompt to Claude Code.